**Removing the time limit on critical-path removals**

In Claude Code's `auto` and `bypassPermissions` modes, removals that target a critical path are subject to a time limit and denials. You can lift both. Afterward, `bypassPermissions` mode shows a prompt with no timer wherever a prompt can be displayed, and `auto` mode hands the removal to its classifier. On Claude Code v2.1.281 or later, this is done by setting `CLAUDE_CODE_DISABLE_DANGEROUS_RM_TIMEOUT` to `1`. Placing it in the `env` block of a settings file has no effect; it must come from the environment that launches Claude Code.

```powershell
$env:CLAUDE_CODE_DISABLE_DANGEROUS_RM_TIMEOUT = "1"
claude
```